Claude Opus 5.6, Claude Sonnet 5.6 and Claude Haiku 5.5 each match Claude Fable 5's 1M context window and 128K max output while costing less than its $10 / $50 (input / output per million tokens).

| Model | Price / MTok | Reliable knowledge cutoff |
| :---- | :---- | :---- |
| Claude Opus 5.6 | $4 / $20 | October 2026 |
| Claude Sonnet 5.6 | $2 / $10 | October 2026 |
| Claude Haiku 5.5 | From $0.10 / $0.50 | June 2026 |

All three cutoffs fall after Fable 5's January 2026.